# Handover note: maintaining the list of accepted risks

You are taking over the weekly list of accepted risks that we build from the Compliance API's Security posture endpoint. An accepted risk is one value of an attestation, which is a person's saved verdict on a security control.

Find the live ones by `status`. A manual control with an accepted risk in effect reports `attested_accepted_risk`, and an automatic control whose check fails reports `failed_check_accepted_risk`. Both have the `rating` `passed`, so a filter on failures misses them, and both include the `attestation` object. An automatic control whose check passes on the accepted value will not be on the list: it keeps the check's own status, and `attestation` is `null`.

Never add a row just because `attestation` is non-null. An attestation that is out of effect can still be returned, while the control gets the status and rating it would have with no attestation. Only the `state` values `in_force` and `null` mean in effect, and `null` turns up on manual controls alone. Kinds that the response normally omits stay `null` after they lapse.

The expiry column cannot be filled from this endpoint, which returns no end date. A saved end date is the `review_date` of the attestation activity. At 00:00 UTC on that date the attestation stops being in effect, and `state` becomes `review_due` unless `check_passing` or `setting_changed` applies.

The owner column comes from `attested_by`, an object with `type` `user_actor` and a `user_id` beginning with `user_`. Our Compliance Access Key must hold `read:compliance_user_data` or `read:org_audit` to receive it. Expect blanks anyway for accounts that are deleted or being deleted, and for an organization where the endpoint does not return who attested.